**Q: My script sits through ten retries before Claude Code reports a failure. Can I shorten that? And could I set it to 50 for another job?**

Use the `CLAUDE_CODE_MAX_RETRIES` environment variable, which sets the number of retry attempts and defaults to 10. Lowering it surfaces failures faster in scripts:

```bash
export CLAUDE_CODE_MAX_RETRIES=2
```

Going up to 50 won't work on its own, because the value is capped at 15. The cap is lifted on Claude Code v2.1.199 or later when you also set `CLAUDE_CODE_RETRY_WATCHDOG`, a variable meant for unattended sessions such as CI jobs. With that watchdog set, the default for transient errors other than capacity errors (`429` and `529`) becomes 300 attempts.